A freelance DevOps consultant looks after Claude API setups for two clients, a bakery chain and a bicycle retailer, each with its own organization. She built a workload identity federation rule for the bakery and would like to reuse it by pointing it at the retailer's workspace.

The Add Federation Rule Workspace endpoint of the Claude API's beta organization API will not link across that boundary. For `POST /v1/organizations/federation_rules/{federation_rule_id}/workspaces`, the rule named in the path and the workspace named by `workspace_id` in the body must both belong to the caller's organization. To enable a rule for the retailer's workspace, she needs a rule that lives in the retailer's organization, and she must call as a member of that organization's side, using an OAuth access token with the `org:admin` scope rather than an Admin API key.